300 requests per minute is the shared allowance for all `GET` and validation requests in the Plugins API, the part of the Claude API available to Claude Enterprise organizations. Requests count against the organization where the key was created, or against the parent organization for a key that has no organization of its own. A script that fetches Plugin versions therefore draws on the same allowance as other Plugins API reads, because Get Plugin Version (`GET /v1/organizations/plugins/{plugin_id}/versions/{version}`) falls under this rate limit.